The release script for a publishing house's copy-editing plugin fails every build whose upload response doesn't show a passing scan assessment. A successful upload was just rejected because the assessment was `null`.

A new version's content scan may not have finished when the Claude Enterprise Plugins API answers `POST /v1/organizations/plugins/{plugin_id}/versions`. The response can contain:

```json
"content_scan": { "status": "processing", "assessment": null, "reason": null }
```

The script should check `status` before treating `assessment` as a verdict, and can read the version again later by ID.

The response is an object whose `type` is `plugin_version`. Its `id` begins with `pluginver_`, and it also includes `plugin_id`, `display_name`, `description`, `manifest_version`, `release_notes`, `created_by`, `content_scan`, `components`, `reach` and `created_at`. Saving `id` lets the script fetch that same version from `GET /v1/organizations/plugins/{plugin_id}/versions/{version}`.